**Q: Our previous IT lead left the company last spring. She created the Enterprise Admin API key our scripts use, so it must have died with her account, right?**

It didn't. A `write:members` key keeps working after its creator changes role or leaves the Claude Enterprise organization. Signing her out with the beta Admin API endpoint `POST /v1/organizations/users/{user_id}/sign_out` wouldn't have stopped it either, because API keys survive a sign-out, including Admin API keys that the person created.

To stop an Enterprise Admin API key, delete it. Open claude.ai's API settings page at `https://claude.ai/admin-settings/api-access` (**API** under **Organization settings**) and look in the **Keys** section. If the key isn't listed there, delete it at `https://admin.claude.com/api-keys`.